**A lightweight VM for isolating an agent**

Boot times under 125ms and memory overhead below 5 MiB are possible for a virtual machine that isolates a Claude Code or Agent SDK agent. Such small VMs are called microVMs. Because VM security depends heavily on the hypervisor and device emulation code, this design removes device emulation that isn't needed, leaving less surface to attack. The technology built for this kind of lightweight microVM isolation is Firecracker.